**Q: What is the `frontend-scaffold-template` folder in the riv2025-long-horizon-coding-agent-demo repo?**

It is a React + TypeScript + Vite template. Its README describes it as a minimal setup to get React working in Vite with HMR (hot module replacement, which updates modules in the browser during development) and some ESLint rules.

The folder lives in Anthropic's GitHub repository anthropics/riv2025-long-horizon-coding-agent-demo, an autonomous agent system that builds full-stack applications from GitHub issues. Keep its status in mind before reusing it: the repository was built for the AWS re:Invent 2025 demo, is archived, and is no longer maintained. The code is provided as-is for reference, and no further updates, bug fixes or security patches will be made.